A chief financial officer reviewing her advisory firm's budget wants a real comparison: what does a list of likely acquirers cost when analysts assemble it, and what does it cost when software does?

Anthropic's case study on OffDeal, an AI-native investment bank, gives both figures. A buyer list would traditionally take a team of analysts more than a week and cost upward of $12,000. OffDeal's buyer sourcing agent, built on the Claude Agent SDK, produces the same list for roughly $200 in compute. OffDeal also claims better coverage. The agent can programmatically sweep every permutation of sector, geography and acquisition history, and for that reason CEO and founder Ori Eldarov said "it surfaces buyers that a human team would be unlikely to find regardless of time or budget." That last judgment is Eldarov's own.